In a running app, the pace calculator is a short Python module that Claude was asked to tidy. The replacement went through, the developer shipped it, and users started seeing marathon times in the wrong units.

The change was made by `claude-opus-5-6` using Claude Platform's text editor tool (`str_replace_based_edit_tool`, type `text_editor_20250728` for Claude 4 and later models), which lets Claude view and modify files while the developer's Python handler executes each command. A result such as "Successfully replaced text at exactly one location." confirms that the text changed; it says nothing about whether the program is still correct.

After Claude makes changes to a file, verify them by running tests or by checking that the code still works as expected. For the pace calculator, that means running its unit tests after each edit, before release. For Python files, a syntax check with `ast.parse` is one quick check.